**Q: Our embedded Zoom meeting isn't working, and I've already confirmed the password field is spelled right. What else commonly goes wrong?**

Besides the password field name, the Zoom plugin's "Custom Meeting UI (Web)" guide (partner-built, in anthropics/knowledge-work-plugins) lists four common failure points:

- The project took the wrong route, using the Video SDK instead of Meeting SDK Component View.
- Backend signature generation is missing.
- OBF/ZAK requirements are missing for meetings outside the app account.
- SharedArrayBuffer headers are missing when higher-end web meeting features are expected.

Two of these come with conditions. The OBF/ZAK item concerns meetings outside the app account, and the SharedArrayBuffer item concerns cases where higher-end features are expected. The guide also references an error-code page at `meeting-sdk/web/troubleshooting/error-codes.md`.